**tau2-bench retail caching pair: the accuracy side**

The caching pair is Anthropic's before-and-after test of prompt caching on tau2-bench retail, run September 8, 2026, with Claude Sonnet 5 at default effort, three runs each on 114 tasks. Uncached runs passed 79.2% and cached runs 76.0%, and no cached run beat any uncached one. Still, that difference amounts to fewer than 4 tasks, while identical cached runs ranged from 85 to 93 passes across days. At this sample size, any accuracy change from caching was too small to measure.